**The "Activate the organization" check in Claude for Government**

**Activate the organization** is a check on the Readiness page of the Claude for Government organization admin portal. When it is unfinished, the organization has been deactivated. Two consequences last for as long as the organization stays inactive: its members cannot sign in, and none of the other readiness checks can be cleared. Anthropic is the party that clears this check.